`ask` is the `evaluated_permission` value of a Claude Managed Agents (beta) tool call that waits for approval. The TypeScript reference custom tool loop accepts the first processed `user.tool_confirmation` from any sender, so a script that can use an API key, a Claude API access token or a self-hosted worker's cloud credentials can approve its own call. The preferred fix is withholding those credentials. Where that isn't possible, record your user's answer before sending it, and run an `ask` call only if that record allows it.